**Does a deny still block when Mode says Allow the request?**

It does, provided **Enforce verdicts** is on. In Claude Enterprise Inference hooks, the labels **Allow the request** and **Block the request** describe the fallback for an AI security server that can't be reached or whose verdicts time out. They don't override a verdict that was delivered, so a deny stops the request under either one. If the server isn't being contacted at all and nothing gets inspected, the setting responsible is **Enforce verdicts** being off.